Estimated costs beside token counts on the Usage page became an option for third-party (3P) deployments of Claude Desktop on 2026-08-25, off by default. In v1.37937.0, the release that introduced them, every estimate used Anthropic list price, because the rate keys only began to work in v1.37937.1. From that version, per-model rates come from `inferenceModelPricing`, and a factor between 0 and 1 that scales all estimates comes from `inferenceModelPricingMultiplier`. The key that displays the estimates is `inferenceModelPricingEnabled`.